Diego, a freelance web developer, selects last night's work from the `claude --resume` list and Claude Code quits with `Couldn't resume the session.` It could not read or process the saved transcript. He is about to retype the whole brief from memory, but there are steps to try first.

The first is a direct retry with the session ID shown in the message:

```bash
claude --resume <session-id>
```

If that fails the same way and his Claude Code version is older than v2.1.285, he should update and then resume again, since those versions fail the resume when the transcript holds an entry they can't read:

```bash
claude update
```

Should the retry fail once more, running `claude` starts a new session.